**`claude plugin marketplace remove` for an ignored marketplace**

`claude plugin marketplace remove <name>` removes a marketplace (a plugin catalog) from Claude Code and uninstalls the plugins that came from it. It is the first step of the general fix for `is added but ignored`:

```shell
claude plugin marketplace remove <name>
```

Afterward, add the marketplace again from a supported source or a local path, then reinstall its plugins. If Claude Code refused the marketplace's name, which `(see the debug log)` signals, re-adding under that same name is refused again.